Tomás, a software developer at a state transportation department, hears teammates talk about a Claude model he cannot find. He checks with his manager: he and they are on the same seat tier, the assignment that determines which models a member's Claude Desktop lists.

With the tier ruled out, the app version is the thing to fix. On Claude for Government, certain models require a newer release of Claude Desktop. Two signs point to this: an error message stating that a newer version is needed, or a model missing from your picker that a colleague on your own seat tier can see.

In either case, Tomás should update Claude Desktop. If he can't do that himself, he asks his IT administrator to update it for him.